**I want to log cached token counts for each Claude call in our Rust backend. Which field do I read?**

Read `message.usage.cache_read_input_tokens`. In the Claude API Rust SDK (the `anthropic` crate, which is in beta), that field on the response holds the number of tokens the request read from the prompt cache. This example marks a long system prompt for caching and logs the count after the call:

```rust
use anthropic::types::messages::{CacheControl, TextBlockParam};

let system = TextBlockParam::new(long_system_prompt).cache_control(CacheControl::ephemeral());
let message = client.messages().create(params.system([system])).await?;
println!("cache read tokens: {:?}", message.usage.cache_read_input_tokens);
```

The count arrives with the message that `create` returns, so logging it needs no additional request. Here `params` is your `MessageCreateParams`.